A chess coaching site has moved its front end into `acme/web` and wants Claude, working from Slack, to make changes there. Claude already writes to `acme-labs/*` and `acme/api`, and that access has to survive.

Those entries live in the write access list of a Claude Tag Bundle, which applies wherever the Bundle is attached in Slack. The Claude Tag API (beta, header `experimental-claude-tag-2026-10-21`, Claude Enterprise organizations only) replaces a list whole, so the Python request carries every current entry plus the new one:

```python
client = anthropic.Anthropic()

result = client.beta.organization.claude_tag.bundles.repositories.update(
    "capp_011CZkZjLP1cWxj5EtMmdgbq",
    repositories=["acme-labs/*", "acme/api", "acme/web"],
)
```

Sending only `["acme/web"]` would remove the other two. Timing matters as well: if a colleague adds a repository in claude.ai after the developer reads the list, and the update omits it, that repository is removed.